Four of the five ways that `/competitive-brief` spots content openings look at what rivals have and you lack: their topics (possible gaps in your strategy), their formats (which could reach new audiences), the audience segments they address (underserved audiences) and the search terms they rank for (SEO content gaps). The remaining one reverses the view, treating topics that only you cover as potential differentiators to amplify. The marketing plugin in Anthropic's knowledge-work-plugins repository lists these under Identifying Content Opportunities in its competitive-brief skill.